Amazon Q in Connect, the Claude-powered customer service assistant from Amazon Connect, has three capabilities that Anthropic's case study lists as shared between agents and end-customers. Real-time response analysis automatically identifies customer intent. Multi-turn disambiguation clarifies complex needs through dialogue. Customizable prompt templates let a business reflect its unique voice, policies and workflows.